An interactive fiction game in Rust sends Claude the whole story so far on every turn. To get the earlier text reused, the developer wrote a helper that hunts for the final piece of the conversation and tags it by hand, and the helper needs fixing whenever the message layout changes.

Prompt caching in the Claude API can be set on the request as a whole. In the beta Rust SDK, calling `params.cache_control(CacheControl::ephemeral())` caches up to the last cacheable block, so he has no need to locate that block himself. A block is one piece of request content, such as a passage of text. With `params` holding the story conversation and `client` built by `Client::from_env()`, the call looks like this:

```rust
use anthropic::types::messages::CacheControl;

let params = params.cache_control(CacheControl::ephemeral());
let message = client.messages().create(&params).await?;
println!("{}", message.text());
```